On call for a climbing gym chain's membership bot, an engineer notices a stale connection to a retired internal server. She can open its details in the Claude Console and read everything, yet she cannot shut it down.

Her role explains it. The connection is an MCP tunnel, the Claude Platform research preview feature that links agents to MCP servers in a private network. She holds the developer role, which can view the **MCP tunnels** page and tunnel details but cannot change them. Archiving is reserved for the organization's admin role, as are creating tunnels, rotating the token and managing certificates.

The fix is to send an admin the tunnel's name and workspace. The admin selects that workspace in the sidebar picker, opens the tunnel's row menu and selects **Archive**, which permanently and immediately stops the tunnel from accepting connections.